While wiring a no-code automation tool to Claude, an operations manager named Fennimore reaches a form that asks which HTTP headers to attach. His goal is to measure the size of support-ticket prompts. He has copied headers from several cloud examples and no longer knows which ones belong.

His account is on Google Cloud (Google managed), and the feature is Claude's Token Count API (beta reference), which counts a Message's tokens without creating the Message. The documented request for that platform sends just two headers:

```bash
-H 'Content-Type: application/json' \
-H "Authorization: Bearer $(gcloud auth application-default print-access-token)"
```

The first marks the body as JSON, and the second carries a bearer token printed by gcloud. The API version is not among them, because this request states it in the body as `"anthropic_version": "2026-10-21"`.